**A new pushed authorization request after a missing callback**

A pushed authorization request creates the `request_uri` used to send a person to approve in linked billing (Claude Platform OAuth, beta), and a new one is the fix whenever no callback arrives. That happens if the person closes the approval page, if the `request_uri` has passed its 10-minute expiry, or if its single use is spent. With an expired or used `request_uri`, the approval page displays an error and the browser isn't returned to your app. Your app has no means of telling the three cases apart.